**Q: Checking my reading of Anthropic's docx skill: Claude isn't supposed to install the Word library before writing its script, right?**

Right. The docx skill in the anthropics/skills repository tells Claude that the `docx` npm package, which it uses to create new Word documents, is preinstalled. Its instruction is not to run `npm install` first, but to write the script and load the package directly:

```js
require('docx')
```

Installation is a fallback with a single condition. Only if that require fails should Claude run `npm install docx`.